**User says no on our consent page**

*New to OAuth here. A user signed up with Claude while adding our connector, got to our page asking whether Claude may access their account, and declined. Where do I send them?*

Send them back to Claude with an error. The page that you describe is your permission screen, where a person allows an OAuth client such as Claude to access their account with you. In connector sign-up with Claude (currently a beta), a decline there is handled by redirecting to the `redirect_uri` in the authorization request that Claude sent you. Include the `state` from that same request and add `error=access_denied`. The exception is a request that you saved over 30 minutes ago: Claude refuses that redirect, so ask the person to connect again from Claude.